A figure uploaded to a Claude Doc as SVG goes missing from the Doc's Word and PDF exports, and pasted SVG isn't accepted, since a Doc takes an uploaded picture. PNG is the format to save for a Doc. SVG still has its place on a Design artboard (one printed page), where the `<svg>` element is put directly. With matplotlib, both files come from the same figure:

```python
fig.savefig("figure.svg")
fig.savefig("figure.png")
```

The warning and the rule are stated in Anthropic's `k12-lesson-differentiation` skill.